**Legacy and live artifacts while Artifacts is off**

Legacy artifacts and live artifacts keep working after a Claude Team or Enterprise organization turns off the Artifacts setting in Organization settings > Artifacts, even though that change blocks the organization's other artifacts. Links already shared to them also keep working, and so do links already shared to chat files or Cowork files. One exception applies: when one of these items was republished as an artifact and shared that way, that link stops working.